Backend processing and in-meeting UI updates call for different Zoom event mechanisms, as the partner-built Zoom plugin in anthropics/knowledge-work-plugins explains in "Retrieve Meeting Details and Subscribe to Events". For backend work, the guide names webhooks and WebSockets, which deliver meeting lifecycle and participant events. Updating an interface during a meeting draws on participant, audio/video, chat and recording events, and the guide assigns that set to the Zoom Meeting SDK.